**I keep adding the same plugin every time someone creates a new channel for @Claude. Is there a less tedious way?**

Yes. The `config-guide` skill in Anthropic's claude-tag-troubleshoot plugin, a Claude Code plugin for setting up and debugging @Claude, recommends putting plugins on identity profiles rather than directly on agent scopes. Once the profile that carries the plugin is bound at org scope, the plugin becomes available everywhere in one step. What you are doing now, attaching the plugin to each agent scope, is the pattern the guide advises against. It forces you to re-add the plugin for every new channel, and you also have to keep all of those attachments in sync by hand.